**Arguments of `client.beta.messages.tool_runner()` in Python**

`client.beta.messages.tool_runner()` in the Anthropic Python SDK (beta messages client) accepts `model`, `max_tokens`, `tools` and `messages`. The `tools` argument holds the `@beta_tool`-decorated functions themselves, in place of the JSON schema dicts that a hand-written loop passes. Chaining `.until_done()` gives back the final message when the tool loop has completed.

```python
final_message = client.beta.messages.tool_runner(
    model="claude-opus-5-6",
    max_tokens=1024,
    tools=[create_calendar_event, list_calendar_events],
    messages=[{"role": "user", "content": "What is on my calendar on March 30, 2026?"}],
).until_done()
```